**Q: After running a tabular review with Anthropic's corporate-legal plugin, is there some list of just the uncertain cells, so I don't have to hunt through the whole grid?**

The `Flags` sheet is that list. The tabular-review skill's Excel Output Spec, in anthropics/claude-for-legal, makes it the second sheet of the workbook and describes it as the verification work queue. It has one row for every cell flagged `unclear` or `needs_review`. Its columns are Document, Column, State, Value (if any), Quote, Location and Note. The spec has the sheet sorted by column, so that a reviewer can batch similar judgments together.